A DevOps engineer at an airline is installing the stack that lets Claude reach crew-rostering tools. The Helm install stops with a hook error, and his habit is to wipe the namespace and start fresh.

For a Claude Enterprise MCP tunnel, he shouldn't delete the `mcp-tunnel` Secret or its namespace. The Secret can hold a certificate authority (CA) that is already on the tunnel. He reads the setup Job's log, looks up the message among the setup errors, and corrects it:

```bash
kubectl -n mcp-tunnel logs job/mcp-tunnel-setup
```

If the Job's pod never started, he corrects whatever this command names:

```bash
kubectl -n mcp-tunnel describe pod <pod>
```

Then he runs setup again, following that procedure, which also says when to use `helm uninstall`. The commands assume an install named `mcp-tunnel`.